Requests that start failing at once on an install of an MCP tunnel in Claude Enterprise, and keep failing until an Owner re-adds a certificate authority (CA) or the engineer replaces it, are the result of a CA revocation. The effect reaches every install that still relies on that CA. Before an Owner revokes anything during a tunnel check, the engineer lists the CAs in use so that each entry under **Certificates** can be compared with the list. A CA with a possibly exposed key must never be restored.